# Test plan: asserting on Claude thinking blocks from a Ruby suite

This plan covers a Ruby application that calls Claude Opus 5.5 through the Messages API with adaptive thinking, where Claude decides whether and how much to think. The `display` setting controls the text in two kinds of thinking block: reasoning blocks and progress update blocks.

**Fixtures.** These are plain Ruby hashes, so the key is `display:`. Code that builds the typed Ruby class instead must spell the field `display_`.

```ruby
SUMMARIZED = {type: "adaptive", display: "summarized"}
OMITTED    = {type: "adaptive", display: "omitted"}
UPDATES    = {type: "adaptive", display: "updates"}
TITLES     = {type: "adaptive", display: "titles"}
```

**Case 1, `OMITTED`.** Send no beta header. Assert that any reasoning block and any progress update block is empty. A stream carries no thinking text in this mode, which is why the answer begins earlier.

**Case 2, `UPDATES`.** Send the beta header `thinking-display-updates-2026-08-18`. Expect empty reasoning blocks, with summary text in progress update blocks only.

**Case 3, `SUMMARIZED`.** No beta header is needed. Both kinds of block hold summary text. Do not write an assertion that separates them, because nothing marks a progress update as different from reasoning.

**Case 4, `TITLES`.** Send the beta header `thinking-display-titles-2026-12-01` and stream the response, since thinking titles in reasoning blocks depend on streaming. Allow zero or more titles per reasoning block, and fail the test if a progress update block has more than one.